A university librarian is compiling a page of recommended AI resources for undergraduates. Her rule is to list only material whose authors she can identify, and she wants to know who stands behind the Claude Academy course AI Fluency for students before adding it.

The course came out of a long partnership between Anthropic and two professors: Rick Dakan of Ringling College of Art and Design, and Joseph Feller of University College Cork. Its content is based on The AI Fluency Framework by Dakan and Feller. In her listing, the librarian can name Anthropic, Dakan, and Feller as the partners, give each professor's institution, and note The AI Fluency Framework as the work the course builds on. Students who read the entry will then see both the company and the academics involved.